**`model_context_window_exceeded`**

`model_context_window_exceeded` is a stop reason, one of the values that report why a Claude response ended. The Anthropic TypeScript SDK added it in version 0.114.0, released on 2026-07-23, and it was the only feature listed for that release. As its name says, the value refers to the model's context window being exceeded.